`ignore_changes` lets edits made in claude.ai or Slack survive on a Claude Tag setting that Terraform manages.

```hcl
lifecycle {
  ignore_changes = [settings.instructions]
}
```

Without it, the next apply reverts outside changes to `enabled`, `instructions`, `model`, `environment_id` and `guest_policy`, restoring a declared setting and clearing an omitted one. It has no effect on the first apply, which still clears a setting that you leave out. The Claude Tag API is a beta available to Claude Enterprise organizations only.